**Connecting to an older Java MCP server without upgrading it**

A Model Context Protocol (MCP) server on Java MCP SDK 0.11.0–0.17.0 refuses Claude Code because it can't parse the elicitation modes in the handshake. When you aren't upgrading the server yet, a configuration change on the Claude Code side works, provided you run v2.1.281 or later. It applies to stdio, `sse`, `http`, and `ws` entries and needs a restart, after which the server is listed as connected in `/mcp`. Take the setting out after the server is upgraded. The line to add to that server's entry is `"bareElicitationCapability": true`.